"The library didn't throw, so the token is fine," reads a comment in the Claude login code of a food truck ordering app. The verify call receives only the token, the keys and the algorithm. For Sign in with Claude, a Beta Service, that may leave claims untested. Most JWT libraries check the signature and `exp`, but many check `iss` and `aud` only when handed the expected values.

The ID token, Anthropic's signed JWT about the user, must be rejected unless all four conditions hold:

- `iss` is `https://identity.anthropic.com/users`.
- `aud` is the app's client ID.
- `exp` is in the future.
- `nonce` matches the random value that the back end stored with the browser session when the sign-in began.

The fix has two parts. Pass the issuer and the client ID to the library as expected values, and compare `nonce` in the app's own code.